Deleting a Claude Tag Bundle that is attached to a channel, group direct message, or workspace gets refused, and detaching it there by hand first is refused too, as is attaching it. Claude Tag read-only mode imposes this on all Bundles apart from the on-call Bundle and a channel's own Bundle. Attaching or detaching elsewhere stays allowed, for example on the Slack defaults (Claude Tag's **Slack** page in claude.ai). The Claude Tag API is in beta, Claude Enterprise only.